**Folder-access prompts returning after a Claude Code update on macOS**

Repeated macOS requests for folder access after updating Claude Code had a known cause before v2.1.295. When background sessions (those shown in agent view, research preview) restarted together following an update, their host processes could launch from the binary's own path, and macOS can treat that path as a separate permissions entry. For installs made with the native installer on macOS, v2.1.295 addressed this by running those host processes from one shared location: `~/.local/share/claude/ClaudeCode.app`.